Each device running Claude Desktop through an LLM gateway needs its own copy of the setting that declares a window other than 1M tokens for unrecognized model IDs. The location is Claude Code managed settings, inside the `env` block, and the key to put there is `CLAUDE_CODE_MAX_CONTEXT_TOKENS`. Administrators should know before editing that introducing new managed settings can displace the policy Claude Desktop applies, sandbox included.